**Commands to toggle the Claude Code renderer, and to check which one I'm on?**

Everything goes through `/tui`, typed inside a Claude Code conversation:

```
/tui fullscreen
/tui default
/tui
```

The first line saves the `tui` setting and relaunches the CLI into fullscreen rendering, the flicker-free mode with mouse support that is in research preview. The second takes you back to the classic renderer. The third, with no argument, prints the name of the active renderer. Two exceptions apply to switching: Claude Code declines when the session has a restriction it can't pass to the restarted process, such as a `--tools` allowlist, and in screen reader mode `/tui fullscreen` prints an explanation without switching, unless you're in an attached background session.